**Q: New to Cowork. Where do I go to look for plugins?**

Open **Customize** in the Cowork sidebar and select **Plugins**. That Plugins page is where you browse, install, and upload plugins, the packages that add skills, connectors, agents, or hooks to Claude.

On that page, select **Discover** to see the plugins available to you. The default marketplace is Anthropic's official catalog, but you aren't limited to it: other marketplaces can be added by URL, for example a Git repository that contains plugin packages. When you find something you want, select it and click **Install**, or use the upload option on the same page if you have a plugin as a file.